A policy researcher left Claude Desktop open during a long afternoon of meetings and came back to a request to sign in again. He suspected the app had crashed and began drafting a support ticket. This is expected behavior in Claude for Government: a session in the app ends after a period of inactivity, and Claude Desktop then asks the user to sign in again. The length of that period is set by the agency, so there is no single number that applies to everyone. To continue, he selects **Sign in again** in Claude Desktop and completes the sign-in in the browser that opens, after which the app reconnects.